The Plintify plugin for Claude handles a set of Italian construction documents that its Claude marketplace listing names one by one. These are the computo metrico (bill of quantities) drawn from the project papers, the capitolato (specifications), the documents abbreviated POS and SAL, the verbale dei nuovi prezzi (new-prices report), the cronoprogramma (works schedule), the closure of the construction site (chiusura del cantiere), and PriMus computi in the XPWE format.